**My MCP App's UI calls tools on my own server when the user clicks around. Will each of those calls pop up Claude's approval prompt?**

No. When the view, the rendered instance of your app's UI in Claude, calls your own server's tools through `app.callServerTool`, the user isn't shown the approval prompt.

That prompt belongs to calls going the other direction. App tools are tools that the view registers, with `app.registerTool` or with the `onlisttools` and `oncalltool` handlers, so that Claude can change what the app shows. Claude asks the user to approve one of those before it runs, unless a saved choice such as **Always allow** already applies to the call.